**Per-session app approval in Claude Code computer use**

Per-session app approval limits what Claude can reach after the built-in `computer-use` MCP server is enabled in the Claude Code CLI on macOS 14 or later. Enabling the server doesn't open every app to Claude. The first time Claude needs a specific app in a session, a terminal prompt shows which apps it wants to control, any extra permissions such as clipboard access, and how many other apps will be hidden if Claude will take full control of the screen. You choose **Allow for this session** or **Deny**. Team and Enterprise access is in public beta.